**Q: Installing Claude Code with the curl-piped-to-bash command gave me `curl: (23) Failure writing output to destination`. I assumed that means I'm not allowed to save a file in this folder. Is that right?**

Not for this command. It doesn't save the script to a folder. It downloads the script and pipes it to Bash for execution:

```bash
curl -fsSL https://claude.ai/install.sh | bash
```

Here both `curl: (23) Failure writing output to destination` and `curl: (56) Failure writing output to destination` mean that Bash never received the complete script. The exit code tells you where it broke. Code 56 indicates the download itself was interrupted. Code 23 indicates curl couldn't write what it received into the pipe, usually because Bash exited early. An unwritable folder is the explanation only when the failing curl command saves a download to a file.